# How to add Sign in with Claude to a plugin, app or website

Sign in with Claude, which Anthropic released in beta on December 16, 2026, lets people create an account or log in to a supported product with their Claude account. The outline below covers what a developer does to support it.

**1. Create an app in Claude Console.** Support for signing in with Claude begins with an app created in Claude Console. From there, follow the steps in Anthropic's docs.

**2. Add the option to your plugin.** Plugins are what connect Claude to apps and tools. A plugin developer adds Claude as a sign-in option from the plugin's MCP server. Anthropic introduced this to make sign-up simpler, since that step is often where potential new users drop off.

**3. Consider your own login page.** The feature is not limited to plugins. You can also place Claude among the sign-in options on the login page of your own app or website.

**4. Check whether billing links apply.** If your customers use Claude Platform, you can additionally let organizations link their billing. Two conditions are attached: the customers have to be Claude Platform users, and the organizations have to be eligible.

Steps 3 and 4 are additions to the plugin integration. A developer whose customers don't use Claude Platform can pass over step 4 and offer Claude as a way to sign up and log in.